A craft-supplies retailer exposes three MCP servers to Claude Platform, named `stock`, `returns` and `stores`. Its engineer has been requesting a separate certificate from the company's own authority for each name and tracking three expiry dates in a spreadsheet.

One certificate is enough. For MCP tunnels on Claude Platform (research preview), the server certificate presented by the tunnel proxy needs a Subject Alternative Name (SAN) with a DNS name matching `<route>.<tunnel-domain>`. Here `<route>` is the subdomain used as a route, and `<tunnel-domain>` is the base domain assigned to the tunnel. A wildcard entry covers all routes:

```text
*.<tunnel-domain>
```

He requests a single certificate with that SAN, signed directly by a CA registered on the tunnel. The setup component does the same thing when it generates certificates itself: its server certificate has a wildcard SAN and 90-day validity.